**A teammate is out sick and I've inherited a repo that uses `ant apply`. What do I need to recognize to read the setup and its scripts?**

`ant apply` is the Anthropic CLI command that keeps Claude Platform resources, such as agents and environments, as version-controlled files. A few mechanics explain what you will see. The command infers each file's resource kind. Files can refer to one another by path. A file named `claude-lock.json` is also part of how the command works.

In the scripts, these are the flags that `ant apply` accepts:

```
--dry-run
--yes
--force
--prune
--upgrade
--lock-file
```

If the command appears in a pipeline definition, that is an expected use, since `ant apply` has a CI setup.